**Q: TestDino `health` tool: what does it check?**

Five things, according to the testdino-health skill in the TestDino plugin (anthropics/claude-plugins-community repository). TestDino's `health` tool confirms:

- PAT validation status
- connection status
- organization access
- project access
- the available modules for each project

A single call therefore shows whether the PAT works, whether TestDino is connected, which organizations and projects are reachable, and which modules each project has. The TestDino plugin's README suggests this prompt to verify access, sent in a new chat after adding the MCP server and reloading the client:

```text
Use the TestDino connector. Call health and tell me which projects I have access to.
```